**Show what the agent is doing without showing its reasoning**

*My app runs long tool loops on Claude Opus 5.6. I'd like users to see status notes as it works, but a reasoning feed would clutter the screen. Is there an option for that?*

There is, in beta. Claude Opus 5.6 (`claude-opus-5-6`) hides progress updates by default. These are passages between tool calls that are longer than a sentence or two. Setting the `display` field of `thinking` to `"updates"` gives you a summary of each one while the reasoning stays hidden:

```json
"thinking": { "type": "adaptive", "display": "updates" }
```

The Messages API request also needs the `thinking-display-updates-2026-08-18` beta header. Show each `text` block and each non-empty `thinking` block in the order received.